A retired network engineer who volunteers securing a local charity's systems logs in to his Anthropic account by requesting a link in his email. He has just been approved, in his own name, for defensive cyber use of Claude and wonders whether his login habits need to change.

They do. An individual holding a Defense Access grant in Anthropic's Cyber Verification Program must sign in to the Anthropic account holding the grant only through Google or an equivalent identity provider. Multi-factor authentication must be enabled on that account from the date access is granted. By December 15, 2026, the account must use phishing-resistant MFA, meaning a security key, a passkey, or a smartcard/PIV, and he must not use email magic-link sign-in. SMS, voice, emailed codes, authenticator-app codes, and push approvals do not count as phishing-resistant.